Updating one phone number in the Zoom Number Management API takes a PATCH to the path that includes its ID, an operation named `updatePhoneNumberDetail`:

```
PATCH /number_management/numbers/{phoneNumberId}
```

Reading that same number is a GET on the path, named `getPhoneNumber`. Listing and deletion use the path without an ID, `/number_management/numbers`, where GET is `listPhoneNumbers` and DELETE is `DeleteNumbers`. The Zoom plugin's inventory places these operations under the Phone Numbers tag.